**Decision guide: tau2 flags for the eval-audit-and-sweep runner**

The eval-audit-and-sweep skill, part of Anthropic's Picking the Right Model workshop, drives Sierra's `tau2-bench` from a sweep script. Each run covers one cell, meaning one pairing of model, thinking setting and effort level. The skill settles the following choices.

*How should a model be named?* Through LiteLLM, in the form `anthropic/claude-<id>`.

*Should the simulated customer change with the cell?* No. The user simulator stays the same everywhere: `--user-llm anthropic/claude-haiku-4-5`.

*How much runs at once?* Inside tau2, set `--max-concurrency 10`. Outside it, the sweep script starts every cell of every trial as a parallel subprocess.

*What goes after `--save-to`?* A slug, never a path. tau2 always writes to `data/simulations/<name>/results.json`, so a path produces a double-nested folder:

```
--save-to sonnet_ton_ehigh_tr0                    # correct
--save-to data/simulations/sonnet_ton_ehigh_tr0   # double-nests
```

Build the slug from the model, thinking, effort and trial so that a rerun can skip cells that have already finished.

*Is `--seed` worth passing?* The skill says to leave it out. tau2 forwards the value to the LLM call, but Anthropic ignores it. A "trial" in this sweep means an independent rerun and nothing more.

*Which flag picks the tasks?* Prefer `--task-ids ...`, which makes the set explicit. The alternative, `--num-tasks N`, takes `tasks[:N]`.

*May a model be dropped to make the sweep cheaper or faster?* No. The only ground the skill gives Claude for removing a model from the cell list is that the user lacks API access to it.